Setting up an experiment on paid advertising, whether an A/B test, a holdout, or a lift analysis, is the job of one skill in the Automations.app plugin PPC & Paid Media Skills. By the plugin listing's account in the Claude marketplace, the experiment designs include guardrails and decisions declared in advance. The skill that does this is called `ppc-ab-test-design`.